`inferenceMaxTokensPerWindow` is the Claude Desktop token limit setting. From v20.12914.0 (2026-12-31), when a user reached this limit, the app sent `custom3p_token_limit_reached` to the organization's collector. Two conditions must both hold for it to be sent: `otlpEndpoint` is set, and `otlpDesktopLogLevel` is something other than `off`. If either condition fails, the collector does not receive it.